A build script at a sailmaking company uploads each new edition of the team's Claude add-on with a scrambled title and an empty description. Its author believed that only the bundled files, and not the labels around them, fell under the company's encryption key. Colleagues can't tell the editions apart.

The scrambling is unnecessary. The company has Claude Enterprise with customer-managed encryption keys (CMEK), and plugin versions in the Plugins API are encrypted with the organization's own key. For each version, coverage includes the display name, description, version number, release notes, files, and list of components, such as its skills and commands.

The developer removes the scrambling step and gives each version a readable display name, a real description, and release notes that say what changed.